# True or False: Five Claims About `/claude-api hillclimb`

The workflow improves a Claude-powered app in rounds, each one scored against a fixed eval. Judge each claim before reading the answer.

**1. Two rounds without progress establish a plateau.**
False. The target must gain less than the threshold delta for K consecutive rounds, with K >= 3. Delta has to sit above the eval's measured noise floor; a finer threshold never fires honestly.

**2. A developer who wants a say in every edit should pick "N rounds".**
False. "One round at a time" is built for steering: propose, run, report, ask again. "N rounds" runs the number the user types, then reports and asks whether to go on.

**3. The model reading transcripts may be stronger than the model under test.**
True, unless the user objects, and it is often worth doing. Its proposals can be helper scripts, code snippets or worked examples when those guide better than additional instructions.

**4. Giving the loop a budget makes it a cost-reduction climb.**
False. A budget is a ceiling on the loop. Making cost the goal imposes a lever order: caching health, prompt audit, a model × effort staircase walk, a prompt climb on the frozen model, a down-left re-probe, and a registered joint confirm. Pre-registered adoption gates and cost-specific stopping rules come with it.

**5. The `/claude-api` skill's cost-optimization checklist governs a cost climb.**
False. That checklist serves teams that have no eval. Within the hillclimb loop, follow the skill's dedicated cost hillclimb guide, and read it before planning rounds.